**`io.modelcontextprotocol/tasks`**

`io.modelcontextprotocol/tasks` is the extension identifier of the Model Context Protocol (MCP) Tasks extension, as given in SEP-2663 (created 2026-04-27, now a Final historical record; the current specification is authoritative). It serves as a key inside the `extensions` object of client and server capabilities. SEP-2663 defines no extension-specific settings, so the value is an empty object, and that empty object indicates support.

```json
{
  "extensions": {
    "io.modelcontextprotocol/tasks": {}
  }
}
```